**Seven capabilities in an oncall-kit example map**

Seven capabilities describe what the invented checkout on-call in anthropics/oncall-kit can draw on: `metrics`, `logs`, `pager`, `code`, `alert-channels`, `deploys` and `incidents`. Some are tied to tool connections, as with `metrics` and Grafana. Others are tied to chat channels, as with `deploys` and #releases, where a release bot posts start and finish messages per service. All seven bindings appear as table rows in `STACK.md` within the fictional run1-webshop example.